The Delegation-Diligence loop is the outer loop of the 4D Framework in Claude Academy's AI Fluency for Small Businesses course, and it frames every AI interaction. At the start, through Delegation, you decide what is right to hand off. Afterward, through Diligence, you take responsibility for what comes back. The other two dimensions do the work in between: Description, which communicates your vision to the model, and Discernment, which judges the output.